**Getting Anthropic TypeScript SDK calls to show up in OpenTelemetry**

*I'm new to tracing. Do I have to wrap or subclass the Anthropic client in TypeScript to get OpenTelemetry spans for my Claude calls?*

No wrapper is needed. Register a global tracer provider, the OpenTelemetry object that creates and processes spans, and an ordinary `new Anthropic()` client produces spans for calls such as `client.messages.create`. Order matters: the registration has to run before the first call you want traced.

```typescript
import Anthropic from "@anthropic-ai/sdk";
import { trace } from "@opentelemetry/api";
import { ConsoleSpanExporter, SimpleSpanProcessor, TracerProvider } from "@opentelemetry/sdk-trace";

const provider = new TracerProvider({
  spanProcessors: [new SimpleSpanProcessor({ exporter: new ConsoleSpanExporter() })],
});
trace.setGlobalTracerProvider(provider);

const client = new Anthropic();
const message = await client.messages.create({
  model: "claude-opus-5-6",
  max_tokens: 1024,
  messages: [{ role: "user", content: "Hello, Claude" }],
});
```